**`signingKeys` on the Server Card (MCP Events)**

`signingKeys` holds an MCP server's webhook-signing public keys under the MCP Events extension (SEP-3415, created 2026-10-05). It is a member of this object, on the remote entry for the MCP endpoint in the Server Card:

```
remotes[].extensionsInfo["io.modelcontextprotocol/events"].webhooks
```

Its value is a JWK set of ed25519 keys (`kty: "OKP"`, `crv: "Ed25519"`), each with a `kid`. Rotation publishes the new key alongside the old one. The location depends on ext-server-card#55, which adds the `extensionsInfo` map to Server Card remotes. It is separate from the OAuth `jwks_uri` (RFC 8414), which carries the authorization server's token-signing keys.